Four tool names appear on one Claude marketplace listing for a plugin that connects data sources and apps to Claude. Three of them begin with `get-`: `get-data`, `get-schema` and `get-dataflow`. The remaining one is `list-dataflows`, written in the plural, unlike the singular `get-dataflow`. These four are the tools shown on the claude.com page for Coupler.io.